Dev already knows which part of his ski-resort app worries him. Claude writes the morning snow report, and it also answers lift-pass questions, but only the snow report is about to change. He'd like to skip explaining that in an opening exchange.

`/claude-api build-eval` builds an eval (example inputs, a runner and a grading method) by interviewing the user, and its first question is what the user wants to measure. An argument passed with the command counts as the answer:

```
/claude-api build-eval the morning snow report
```

Given that argument, the assistant confirms the snow report as the target and does not ask from scratch. Run with no argument, the command opens by asking which use-case or feature to evaluate, and which one needs a number first if the app does several things. Either way the interview pins down one flow per eval.